**How do I describe a request to Claude in the C# SDK? Specifically, where do the token limit, the prompt and the model go?**

All three go on one object of type `MessageCreateParams`. In the Anthropic SDK for C# (version 10 or later of the `Anthropic` NuGet package), that object describes a message request through properties such as `MaxTokens`, `Messages` and `Model`:

```csharp
MessageCreateParams parameters = new()
{
    MaxTokens = 1024,
    Messages = [new UserMessageParam("Hello, Claude")],
    Model = Model.ClaudeOpus5_6,
};
```

Here `MaxTokens` is set to 1024, `Messages` holds a single user message, and `Model` names the Claude model to use. Building the object does not send anything. Pass it to an `AnthropicClient` with `await client.Messages.Create(parameters)` to make the call to the Claude API.